**Rule 4 of the handoff contracts: every timestamp carries its zone**

"Every timestamp carries its zone" is a rule of the handoff contracts in the Claude for Manufacturing plugin. No naive timestamp, meaning one without a time zone, crosses a contract boundary. A producing skill that reads naive times first resolves them against the source clock declarations in the `## Plant context` block. Where it cannot, the field is emitted as unresolved rather than assumed. Time handling is defined in `skills/onboarding/reference/time-config.md`.